# Troubleshooting: The Anthropic Terraform Provider Stops or Refuses a Setting

The following entries cover the beta Anthropic Terraform provider, `anthropics/anthropic`.

### `terraform init` looks for `hashicorp/anthropic`

A module that uses the provider is missing its own `required_providers` entry, so Terraform tries the `hashicorp` name and halts. Add the entry to every such module. In child modules omit `version`, which belongs only in the root:

```hcl
terraform {
  required_providers {
    anthropic = {
      source = "anthropics/anthropic"
    }
  }
}
```

### The provider stops after `workspace_id` is added on the Claude API

Compare the value with the workspace of your credential. On the Claude API this argument is optional and does not select anything: the credential picks the workspace, and a mismatch halts the provider. Correct the value, remove it, or switch to a credential for the intended workspace. The rule has a single exception, available from provider 0.2.0. An API key that isn't scoped to a workspace works in whichever one `workspace_id` names. Admin API keys are not covered by that exception.

### `organization_id` or `profile` is refused

Check the `platform` argument. Under `platform = "aws"` (Claude Platform on AWS) and `platform = "google_cloud"` (Claude Models on Google Cloud, Anthropic managed), neither setting is accepted. Delete both from the provider block. On these two platforms the provider authenticates with the cloud's credentials in place of Claude API credentials, and fewer resources are available.

### The provider stops with `platform = "bedrock"`

For Claude Managed Agents on Amazon Bedrock, see whether `AWS_BEARER_TOKEN_BEDROCK` is set in the environment. Its presence stops the provider, so unset it. While you are there, confirm that Terraform is running as an IAM role and not as an IAM user.